**Q: We're debating at work whether keyword search actually contributes anything when it's mixed with embeddings. Did the Claude Cookbook RAG example show where its results came from?**

Yes. The hybrid search evaluation in the Claude Cookbook guide "Enhancing RAG with contextual retrieval" (September 13, 2024) reported the share of retrieved results from semantic (contextual embedding) search and from BM25 keyword search, for each number k of results returned:

- k=5: semantic 54.6%, BM25 45.4%
- k=10: semantic 57.6%, BM25 42.4%
- k=20: semantic 60.8%, BM25 39.2%

The semantic share grew as k increased, while BM25's share fell from 45.4% to 39.2%. When reading these shares, note that a chunk found by both methods counts 0.5 toward each. The figures come from 248 queries over a dataset of 9 codebases.